**Environment variable names and defaults for the C# `AnthropicClient`**

*Writing a deployment config. Which env vars does the Anthropic C# SDK read for credentials and the endpoint, and what are the defaults?*

Three properties of `AnthropicClient` cover the credential and the base URL, and each has a matching environment variable.

- `ApiKey` corresponds to `ANTHROPIC_API_KEY` and has no default value.
- `AuthToken` corresponds to `ANTHROPIC_AUTH_TOKEN` and has no default either.
- `BaseUrl` corresponds to `ANTHROPIC_BASE_URL` and defaults to `"https://api.anthropic.com"`.

Your config can leave out the base URL unless requests should go to another address. The client has further options beyond these three, including request timeouts and retry settings.